Students using a history flashcard maker can "start a new chat from this answer." The app lifts Claude's earlier reply, source references included, and submits it as the student's opening message. On Claude API version `2026-10-21`, these new chats fail immediately while ordinary ones work.

The copied content is a `text` block that still has its `citations` field filled in, and it now sits in a message with the `user` role. Under API version `2026-10-21`, a `text` block with non-empty `citations` in a `user` message fails validation with HTTP 400 `invalid_request_error`.

Sending the same body again gives the same result, because a 400 is not retryable. The app should strip the citations when it copies a reply into a `user` message, carrying over only the text, so that no `text` block there has non-empty `citations`.